Hiding a sensitive input from the support agent in a Zoom Cobrowse SDK session begins with a CSS class on the field, as in the customer example of the zoom-cobrowse-sdk skill:

```html
<label>SSN: <input type="text" class="pii-mask" placeholder="XXX-XX-XXXX"></label>
```

The class takes effect because the initialization settings point at it:

```javascript
piiMask: {
  maskCssSelectors: ".pii-mask",
  maskType: "custom_input"
}
```

That same settings object also turns on drawing for both roles with `allowAgentAnnotation: true` and `allowCustomerAnnotation: true`. The setting responsible for the masking is `piiMask`.